**Threat modeling: a rogue process in our cluster. Does the tunnel proxy stop it?**

Claude Enterprise MCP tunnel. Suppose some unrelated workload gets hijacked and has network reach to the proxy.

**Answer:** The proxy won't stop it. An MCP tunnel's proxy, the component that decrypts requests and forwards them to your servers, doesn't authenticate its caller. Any process that can reach the proxy can therefore reach your MCP servers, and that includes callers inside your own network. Neither of the external protections helps here: Anthropic's restriction on tunnel access stops callers on the internet, and the TLS session covers only the hop from Anthropic to the proxy. Require OAuth on each MCP server so that such a process still has to sign in before it can use any tools.